An analyst who covers developer tools is drafting a note and has hit a question: if language models begin writing and refining their own instructions, does a public catalog of human-shared ones lose its purpose? Anthropic put that question to Andrew Qu, Vercel's Chief of Software, about skills.sh, the registry he built on Anthropic's open Skills spec. Asked whether LLMs authoring and improving skills changes what such a registry is for, Qu said, "I don't think so." His reason was that it is in line with how he designed skills.sh from day one. He said he always imagined skills as "a kind of mutable knowledge," meaning knowledge that gets changed after installation: each install from skills.sh produces a local copy, and he has watched people edit those copies.